**Q: Someone told me the productivity plugin from Anthropic lets you write in office shorthand and skip the follow-up questions, but only after its memory is filled in. Is that what it claims?**

Yes, including the condition. The README for the productivity plugin in Anthropic's knowledge-work-plugins repository says that once memory is populated, Claude decodes workplace shorthand with "No clarifying questions. No round trips." Its example:

```
You: ask todd to do the PSR for oracle

Claude: "Ask Todd Martinez (Finance lead) to prepare the Pipeline
         Status Report for the Oracle Systems deal ($2.3M, closing Q2)"
```

A first name becomes a full name and role, the abbreviation PSR becomes Pipeline Status Report, and "oracle" becomes a specific deal with its value and closing quarter. The memory in question is the plugin's two-tier system, which teaches Claude the user's shorthand, people, projects and terminology.